A data analyst named Wen had saved a recurring job in Claude Code that summarized a sales export. After updating and opening a fresh session, she noticed that the summary never came.

Claude Code 2.1.329 (November 19, 2026) changed saved scheduled tasks. In new signed-in sessions, most tasks saved by earlier versions need scheduling again. Wen has two routes: schedule the task again in the new session, or reopen the session that the task belongs to with `--resume`, which still runs it.

That release also changed the "Exit and stop tasks" choice. It ends the session's scheduled tasks so that they don't run again on resume. The exception is exiting while Claude is responding, when the tasks are not ended this way. If Wen wants her tasks gone for good, she waits for Claude's reply to finish before she picks that choice.